**Looking into a subsidiary's plugin marketplaces from the parent**

Henrik administers a holding company whose subsidiaries each have their own Anthropic organization, linked under one parent. He wants to list a subsidiary's plugin marketplaces using the key he already holds.

This works when his key is a `read:org_audit` or `read:compliance_org_data` key created for all of the parent organization's linked organizations. With such a key, the `organization_id` argument of `anthropic_beta_plugin_marketplaces`, a data source in the public-beta Anthropic Terraform provider, selects a child organization to read instead of the one the key was created in. He gives either the child's UUID or its `org_`-prefixed ID.

```hcl
variable "child_org" {
  type = string
}

data "anthropic_beta_plugin_marketplaces" "subsidiary" {
  organization_id = var.child_org
}
```

A value that is neither form returns a 400. An organization that is not a child of the key's parent, or one where the Plugins API is not available, returns a 404.